**Letting the coordinator check sources on the web**

Every thread in a Claude Managed Agents (beta) multiagent session takes its tools from its own agent's configuration. A research lead that confirms the sources cited by its workers therefore gets web access in its own definition. When creating the lead with `client.beta.agents.create` in Python, set an `auto` permission policy as the default and switch on the two web tools by name in `agent_toolset_20260401`:

```python
tools=[{"type": "agent_toolset_20260401",
        "default_config": {"permission_policy": {"type": "auto"}},
        "configs": [{"name": "web_fetch", "enabled": True},
                    {"name": "web_search", "enabled": True}]}]
```